`workspace_id`, `base_url` and `organization_id` are among the config keys that `ant profile set` can edit on a profile, the Anthropic CLI's saved Claude API login. The command has two limits. It works only on a profile that already exists and never creates one. It also leaves credentials that were already issued bound as before, so a new `ant auth login` under that profile is needed to mint a token for the new target.

```sh
ant profile set workspace_id wrkspc_01... --profile <name>
ant auth login --profile <name>
```